The `between_tools` thinking type should come out of Messages API requests that move from Claude Sonnet 5.5 to Claude Opus 5.6. Other starting models have different thinking cleanup:

* **`disabled` thinking type:** remove it when leaving Claude Opus 5, 4.8, 4.7, 4.6, 4.5, 4.1, or Claude Sonnet 5.
* **Thinking budgets:** replace them with an effort level when leaving Claude Opus 4.6, 4.5, or 4.1, because Claude Opus 5.6 rejects budgets.